**Support ticket: `invalid_request_error` when counting a linked PDF with the Claude API**

*Customer:* Our Python service sends a manual to Claude Opus 5.6 as a `document` block with a `url` source. The Messages API accepts it, but `count_tokens` returns `invalid_request_error`. We also want the count call to load the manual into the prompt cache, and we worry that the extra calls will throttle our real traffic.

*Reply:* The token counting endpoint, which estimates input tokens before a message is sent, does not support `url` or `file` document sources. It accepts PDFs encoded as base64, under the same PDF requirements that the Messages API applies. Read the file from disk and embed it:

```python
import base64
import anthropic

client = anthropic.Anthropic()

with open("/path/to/document.pdf", "rb") as pdf_file:
    pdf_base64 = base64.standard_b64encode(pdf_file.read()).decode("utf-8")

response = client.messages.count_tokens(
    model="claude-opus-5-6",
    messages=[
        {
            "role": "user",
            "content": [
                {
                    "type": "document",
                    "source": {
                        "type": "base64",
                        "media_type": "application/pdf",
                        "data": pdf_base64,
                    },
                },
                {"type": "text", "text": "List the safety warnings in this manual."},
            ],
        }
    ],
)

print(response.json())
```

The printed JSON holds one field, `input_tokens`.

Loading the cache this way will not work. Prompt caching takes place only when a message is actually created. You can keep `cache_control` blocks in the counting request, but the endpoint produces its estimate without running any caching logic, so the manual remains uncached afterward.

Your traffic is safe from throttling by these calls. Token counting and message creation have separate, independent rate limits. Counting many PDFs uses none of your message creation allowance, and a burst of message creation leaves the counting allowance untouched.